**Q: Which Rust calls manage Managed Agents sessions? I need to create, fetch, update and eventually clean them up.**

Sessions are handled through `client.beta().sessions()`, in the beta part of the Anthropic Rust SDK:

| Method | Endpoint | Returns |
| --- | --- | --- |
| `create(SessionCreateParams)` | `POST /v1/sessions` | `BetaManagedAgentsSession` |
| `retrieve(SessionRetrieveParams)` | `GET /v1/sessions/{session_id}` | `BetaManagedAgentsSession` |
| `update(SessionUpdateParams)` | `POST /v1/sessions/{session_id}` | `BetaManagedAgentsSession` |
| `archive(SessionArchiveParams)` | `POST /v1/sessions/{session_id}/archive` | `BetaManagedAgentsSession` |
| `list(SessionListParams)` | `GET /v1/sessions` | `Page<BetaManagedAgentsSession>` |
| `delete(SessionDeleteParams)` | `DELETE /v1/sessions/{session_id}` | `BetaManagedAgentsDeletedSession` |

For cleanup there are two separate methods. Awaiting `archive` returns the session as a `BetaManagedAgentsSession`, and awaiting `delete` returns a `BetaManagedAgentsDeletedSession`.